Failures jumped sometime after lunch, and every team insists that it touched nothing. Dana, who maintains the build infrastructure, needs a list of suspects grounded in what actually changed.

The "Timeline" check, second in the fictional example test-failures reference of Anthropic's On-Call Kit, starts by finding when the failure rate moved. It then lists everything that changed in the preceding 2 hours, in four categories: deploys of CI-infrastructure services, config or flag changes, merges to the pipeline definitions, and runner-image updates. The reference names where to look:

```
(sources: {{deploys}}, {{code}} — recent merges to ci/ paths)
```

The placeholders `{{deploys}}` and `{{code}}` stand for capabilities rather than specific vendors. This step matters because the reference says to stop the first checks once the timeline explains the symptom, so a matching change in that window can end Dana's search.